Tomasz is writing the first lines of a browser page that will test visitors' readiness for a live product demo. He sees two classes mentioned and wonders whether he must create both before anything works.

Only one is part of the required setup. In the lifecycle given by the probe-sdk skill of the Zoom plugin for Claude, the Zoom Probe SDK is initialized like this:

```js
const prober = new Prober()
const reporter = new Reporter() // optional
```

The `Prober` instance is what the initialize step creates. The `Reporter` instance is optional, and the skill describes its use as standalone feature or basic reports. If Tomasz has no need for those standalone reports, he can leave the second line out and go on to the permissions-and-devices step with only the `prober`. If he later wants a standalone feature or basic report, he adds `reporter`.